Paytm Payment Gateway is a listing on the Claude marketplace, found at claude.com/marketplace/plugins/paytm-for-business. It links a Paytm merchant account to Claude so that Claude has access to that merchant's payment operations. The listing carries the tagline "Make Claude your Paytm Payments assistant." The URL slug reads paytm-for-business, while the name shown on the page is Paytm Payment Gateway.